**Choosing a review mode in the openshell-policy quickstart**

When an agent in an NVIDIA OpenShell sandbox is blocked, the `openshell-policy` quickstart (anthropics/claude-quickstarts) can let it propose a network rule. The ceiling is the signed limit on what that kind of agent may ever reach. The `review.mode` setting in `agentpolicy.yaml` decides what happens to a proposal inside the ceiling, and it matters only where proposals are on.

- Choose `manual` if a person should make the call. The proposal is recorded as "recommend approve" and waits for someone to run `openshell rule approve`.
- Choose `auto-within-ceiling`, the demo's mode, for approval without a person. It approves only if OpenShell's own risk check also reports no findings.
- Choose `claude` if you accept an experimental option. A reviewer agent may approve, reject with guidance, or escalate.

No mode lets anything past the ceiling. In all three, a proposal outside it is rejected, while a proposal the prover cannot decide, or one reaching a host and port in the profile's `revoked.txt`, is left for a person. OpenShell also files its own draft, `allow_<host>_<port>`, for every connection it denies, covering any method and path. The reviewer rejects those without a proof (`gateway_draft`) and does not count them against the session, since nobody asked for them.

Anyone approving by hand should know that the ceiling binds `agentpolicy` and not the OpenShell gateway. A rule approved there with `openshell rule approve`, or written with `openshell policy update`, is live at once with no proof. The approval is recorded as a grant, the update is not recorded at all, and either is checked only at the session's next work item. Approve only what the ledger shows proved inside (`recommend_approve`), and reject the rest with a reason the agent can act on.